**The Alpha Vantage MCP Server: An Overview**

The Alpha Vantage MCP Server is a market-data integration listed in the Claude marketplace on claude.com, where an "Add to Claude" button lets a user add it to Claude. Its purpose is to supply stock market data for quantitative finance workflows. The categories it covers are stocks, options, fundamentals, earnings, SEC filings, indices, news, exchange rates, commodities and other trading signals.

Prices form the base of the offering. For any ticker, meaning the symbol under which an instrument is quoted, the server returns real-time and historical stock prices, quotes and price history. This coverage spans seven kinds of instrument: stocks, ETFs (exchange-traded funds), mutual funds, options, forex, commodities and global indices. On the question of data quality, the marketplace listing states that the server is "Licensed by major global exchanges for institutional-grade accuracy."

Beyond single tickers, the server offers a view of the wider market. It gives access to 200+ global market indices, to ETF profiles and their sector allocations, and to lists of the top gainers, top losers and most active tickers.

The listing names four kinds of work for which the Alpha Vantage MCP Server is built: portfolio analysis, valuation modeling, quantitative research and agentic workflows. It describes the intended scale of use as running "from quick ticker lookups to multi-step financial analysis." A request for one current quote sits at the first end of that range, while a task that combines price history, index data and an ETF's sector allocation sits nearer the second.